The web console that a self-hosted Claude Managed Agents server provides is the option for working entirely in a browser. From it you can create agents and run sessions, and you can manage environments, credential vaults, memory stores, and skills. Neither an SDK nor a CLI is involved. When you would rather automate, the same work is available by calling the server's API from your own code or from the `ant` CLI.